**`unstable_v2_createSession`**

`unstable_v2_createSession` creates a session in the V2 Session API of the Claude Agent SDK. In TypeScript it takes an options object that sets the model, and the session it creates has the `send()` and `stream()` methods. A basic use creates the session, sends a message, and loops over the streamed messages:

```typescript
await using session = unstable_v2_createSession({ model: 'sonnet' });
await session.send('Hello!');
for await (const msg of session.stream()) { /* ... */ }
```